**Managed MCP servers that need no OAuth client from the administrator**

Three common services let Claude Desktop register itself as an OAuth client, so an administrator creates no app, client or secret at the provider. The matching **OAuth** menu choice is **Auto-register (dynamic client registration)**. A new entry starts from **Add → Blank** and uses **Streamable HTTP** as its transport. What differs between the entries is the address:

- `https://mcp.sentry.dev/mcp` is Sentry.
- `https://mcp.notion.com/mcp` is Notion.
- `https://mcp.linear.app/mcp` is Linear.

These entries are managed MCP servers, meaning servers that an organization's administrator configures for its Claude Desktop users.